Claude Code served Datadog's engineers in four categories of work, according to a July 21, 2026 claude.com article. Targeted changes covered bug fixes, performance optimizations and bridges to existing services. Large refactors formed the second category. Replacing large parts included new sharding algorithms and autoscaling redesigns. Building entire systems included replacing MongoDB with Postgres, BYOC control planes and ingestion pipelines from scratch. As work moved across these categories, Datadog saw it become more complex to generate and more ambiguous to verify.